**Stamps and downloads in the PDF Viewer plugin**

The PDF Viewer plugin, from Anthropic's anthropics/knowledge-work-plugins GitHub repository, can stamp approvals onto a PDF. Available labels include APPROVED, DRAFT and CONFIDENTIAL, and any custom label can be used as well. After stamps or other annotations have been added, the annotated PDF is exported by downloading it from the toolbar of the plugin's interactive viewer.